Porting a deny-from-the-loop pattern from TypeScript, Java, PHP or Ruby to Go does not work on the Claude API's beta tool runner. Those SDKs let you answer Claude's tool calls yourself and so keep the function from executing; Anthropic's Go SDK has no equivalent. The only place on the Go runner to refuse a call is the tool's handler, where your code checks for approval and, if it is denied, hands back a "user declined" result. The method that looks like a candidate, `AppendMessages`, does not take over, and the handler still runs.